**Why a relative path can't slip past a path-matching hook**

A hook that guards certain files might seem open to evasion through a home-directory shortcut or a relative spelling of the same location. Claude Code closes that gap for its `Write`, `Edit`, and `Read` tools by expanding `~` and relative paths first and running hooks afterward. What a `PreToolUse` hook, which runs before the tool call is processed, finally sees is the full absolute form, delivered in `tool_input.file_path`.